**Question:** Which values can the truncation settings take when I fetch a session transcript from the Claude Compliance API, and do cloud sessions follow different rules from local ones?

**Answer:** The rules match on both transcript endpoints: `GET /v1/compliance/apps/sessions/local/{session_id}/messages` for sessions on users' machines, and `GET /v1/compliance/apps/sessions/remote/{session_id}/messages` for sessions in the cloud. The truncation parameters are `tool_use_input_max_bytes` and `tool_result_max_bytes`. Each accepts either a positive byte count or `-1`, which means the server maximum. A value such as `0` is neither, so it returns a 400 `invalid_request_error`. This request sets a byte count on one parameter and asks for the server maximum on the other:

```text
GET /v1/compliance/apps/sessions/remote/{session_id}/messages?tool_use_input_max_bytes=2048&tool_result_max_bytes=-1
```